`memory_store_id` and `memory_id` are the two path parameters of Delete a Memory, a beta endpoint of the Claude API. Both are strings. `memory_store_id` identifies the memory store that holds the memory and has the form `memstore_...`. `memory_id` identifies the memory to delete and has the form `mem_...`. They fill the two placeholders in the route:

```
DELETE /v1/memory_stores/{memory_store_id}/memories/{memory_id}
```